A business that wants the shopping agent or the merchant agent from Anthropic's anthropics/commerce-agents repository to work with its own systems needs a layer that turns those systems into records the agents can read. What that layer must do is defined by the method docstrings in each role's `backend.py` and `types.py`, which serve as the contract, and working versions appear in the retail and telecom examples. In Claude Commerce Agents, this translation layer consists of `StorefrontBackend` and `MerchantBackend`.